An empty `path_prefixes` list on a Claude Tag Bundle credential matches every path on the credential's hosts. Sending JSON `null` for the field has the same effect, because the Claude Tag API (beta, Claude Enterprise organizations only) stores it as an empty list. The field is optional when adding a credential and defaults to every path. These two values are equivalent in a request:

```json
{ "path_prefixes": [] }
```

```json
{ "path_prefixes": null }
```